When a sales rep complained that the team's Zoom Team Chat bot had ignored her, support engineer Fatima had no record of whether Zoom had contacted the server at all. She wants to know what to write down for each incoming request.

Logging webhook activity is one of the best practices in the Team Chat webhook guide of the partner-built Zoom plugin, found in Anthropic's knowledge-work-plugins repository. A webhook is the HTTP POST that Zoom sends when an event occurs. The guide's example logs the event name together with an ISO timestamp from `new Date().toISOString()`, the account in `payload.accountId` and the user in `payload.userId`, before the event is handled.

```javascript
app.post('/webhook', (req, res) => {
  const { event, payload } = req.body;
  
  console.log(`[Webhook] ${event}`, {
    timestamp: new Date().toISOString(),
    accountId: payload.accountId,
    userId: payload.userId
  });
  
  // ... handle event
});
```